Claude keeps telling a support team in Slack that the weekly handoff happens on Thursdays, although it moved to Mondays last month. The team lead has been correcting each reply by hand.

The stale detail is likely sitting in a memory note, one of the notes that Claude Tag, the Claude app for Slack channels, keeps. Anyone in the channel can ask Claude what it remembers there and tell it to correct or delete a note, so the lead can fix it in the channel.

An Owner of the Claude organization can also view, edit, and delete notes directly. Under **Claude's access > Channels**, the Owner opens the workspace's page, or a channel's page when that channel has memory of its own, opens the **⋯** menu, and selects **View memory files**. The **Memory** tab of the **Activity** page opens the same files.